**Q: I've used Claude Code's auto memory, which is basically files in a directory. How does that idea carry over to an agent that runs indefinitely?**

The file model carries over, with durable storage behind it. Anthropic's guide "Building always-on agents" explains that these agents work across many disjointed runs and rely on memory for continuity, and that memory should have its own store, as the event inbox and timers do. Claude Code's auto memory and the Messages API's memory tool both implement memory as a directory of files. For an always-on agent, the directories should map to durable storage, usually a database or an object store, so that memories outlive the worker, the service that starts runs.